**Q: Checking my notes: on the Zoom Phone Dashboard, default emergency address users and nomadic emergency services users each have their own scope. Do I have that right?**

You do. The granular OAuth scopes reference in the partner-built Zoom plugin for Claude (anthropics/knowledge-work-plugins) lists the Dashboard endpoint "List default emergency address users" with `phone:read:default_emergency_address:admin` or `phone:read:default_emergency_address:master`. It lists "List nomadic emergency services users" with `phone:read:nomadic_emergency_services:admin` or `phone:read:nomadic_emergency_services:master`. Neither should be confused with `phone:read:list_emergency_addresses:admin`, which the same reference gives for "List emergency addresses" in a separate Zoom Phone group called Emergency Addresses.